**Does `claude mcp get` always try to contact the server? And why does it say "Rejected" for one when `claude mcp list` never shows that status?**

Four MCP (Model Context Protocol) statuses in Claude Code describe a configuration decision, and for those `claude mcp get <name>` prints the status without connecting to the server:

- `Pending approval`
- `Rejected`
- `Disabled for this project`
- `Blocked by enterprise managed policy`

The two commands differ on one of them. `claude mcp list` prints three of the four and leaves out `Rejected`, so `claude mcp get` is the one that reveals a rejection. Separately, both commands hide a server blocked by an allowlist, denylist, or other restriction in managed MCP configuration.